**Q: Our credential helper reads a file by a relative path and stopped finding it after a Claude Desktop update. It's set in managed configuration on a third-party (3P) deployment. What changed?**

The directory that helpers start in changed. Claude Desktop v5.1231.0 (2026-11-10) made the credential, client-secret, headers and environment helpers set in managed configuration start in `/` on macOS and Linux and in `System32` on Windows. A helper that reads or writes a file by a relative path must now use the file's full path. Edit your credential helper accordingly, and check any client-secret, headers or environment helpers for relative paths as well, since the change covered all four kinds.